A hobbyist writing a Windows app for his chess club's Zoom lessons hits a failed build and a block of compiler output that he does not understand:

```
error C2259: 'AuthServiceEventListener': cannot instantiate abstract class
note: see declaration of 'AuthServiceEventListener'
note: due to following members:
'void IAuthServiceEvent::onNotificationServiceStatus(SDKNotificationServiceStatus,SDKNotificationServiceError)': 
  is abstract at auth_service_interface.h(256)
```

The Virtual Method Implementation Guide in the partner-built Zoom plugin, from Anthropic's knowledge-work-plugins repository, explains this message. It appears when a Zoom Windows Meeting SDK listener class omits a pure virtual method, one that the interface declares with `= 0`. The notes tell him what to add. The missing method is `onNotificationServiceStatus`. Its parameter types are `SDKNotificationServiceStatus` and `SDKNotificationServiceError`. Its declaration is at line 256 of `auth_service_interface.h`. He implements that method in his class, keeping the types and their order exactly, and builds again.